**Decision Guide: Matching a Contract Task to LinkSquares Tool Names**

LinkSquares is a Claude marketplace plugin that, by its listing's description, brings contract lifecycle management and contract intelligence into Claude. Without switching applications, a user can take action on legal work, search the contract repository, manage legal requests and create agreements. The plugin exposes tools, which are named operations, and the listing identifies them by name. The questions below pair common contract tasks with the names that refer to them.

**Is the task about an agreement?** Two tools are named for agreements: `create_agreement` and `download_agreement`. The first matches the listing's statement that agreements can be created from Claude.

**Does it involve a contract template?** The template tools are `list_contract_templates` and `start_contract_template`.

**Does it concern a form field?** One tool name covers this subject, `update_form_field`.

**Is it a search for contract material?** The plugin includes `search_documents_public` and `search_results_public`, whose names line up with the listing's mention of searching the contract repository.

**Is the text of a document the subject?** The relevant name is `get_full_document_text`, which belongs with the two search tools as part of the plugin's search and document set.

**Is a file upload involved?** LinkSquares has two upload tools, `render_file_upload_widget` and `list_uploaded_files`.

These six questions account for ten of the plugin's tools: five for agreements, templates and form fields, and five for search, documents and uploads. The plugin's other tools are named for legal requests.